`distinct_user_count`, `enable_count` and `invocation_count` are numeric count fields on each row returned by Get Skill Usage, the Claude API endpoint at `/v1/organizations/analytics/skills`. They sit at the top level of the row, beside `skill_name`, and are not nested inside a per-product object such as `chat_metrics`. The example response shows each as a number:

```json
"distinct_user_count": 0,
"enable_count": 0,
"invocation_count": 0
```

Calling the endpoint requires a Claude Enterprise plan and an API key with the `read:analytics` scope.